Server-managed settings, which Owners on Claude for Teams or Claude for Enterprise configure in the claude.ai console, reach Claude Code by fetch. The client requests them from Anthropic's servers at startup and then polls for updates every hour during active sessions. One kind of client works differently: when signed in through a Claude apps gateway, it gets its settings from the gateway and waits for that fetch to finish before the session starts.